# Review: a "tool failure rate" panel built on Claude for M365 diagnostic logs

**Proposal under review.** A team on Claude Enterprise routes telemetry from the Claude add-ins for Excel, PowerPoint, Word, and Outlook to its own OpenTelemetry collector. The proposed panel counts log records whose body is `tool_execution_failed`, labels the result "total tool failures", and parses each body for the error message.

**Comment 1: the total is wrong.** Diagnostic log records, which the add-in sends when it logs a warning or an error, are not a count of failures. A tool call that fails in a way the add-in expects sends no `tool_execution_failed` record. A change the user declined and a tool that a policy blocked are both examples, although some policy refusals send a record of their own. Failed tool calls by a PowerPoint slide worker send none either.

**Comment 2: script failures are sampled unevenly.** When a script Claude wrote for `execute_office_js` throws an error, or Office rejects one of its calls, a record is sent for about one failure in a hundred. A script that times out, or that the add-in refuses to run, produces a record every time. Adding these together overweights timeouts and refusals.

**Comment 3: the body has nothing to parse.** It is a fixed message from the add-in's code, not error text and not content from the conversation or document.

**Suggested change.** Rename the panel "logged tool failures" and group by the attributes a record can carry: `tool_error_type` for the tool's failure class, `error_type` for the add-in's error category, `exception.type` for the error's name (usually its class name), `error_code` from Office or the failed request, `http_status` for a failed HTTP request, and `component` for the part of the add-in that logged it.